Every morning Felipe copies paragraphs of Claude API documentation into his coding agent's chat so that it can work on his wedding seating planner. He would like the agent to read current pages itself.

An agent has two routes to live Claude Platform documentation. The recommended one is the Claude Platform docs MCP server, which supplies the session with tools such as `search_docs` and `get_doc`; when they are available, the agent uses them. A tool counts as this server's only if the server's name contains `claude-platform`.

The second route applies when those tools are absent from the session or when a call to one of them fails. The agent then uses a web fetch tool or `curl` on the docs URL, where a `.md` ending returns Markdown:

```bash
curl https://platform.claude.com/docs/en/build-with-claude/overview.md
```

The agent should attempt that fetch instead of assuming access is blocked.